To show video in a Linux application built on the Zoom Video SDK, a developer has to work from raw YUV420 frames and implement the rendering. The Zoom plugin's `video-sdk/linux` skill, in anthropics/knowledge-work-plugins, explains why: the Linux SDK lacks the Canvas API that the Windows and macOS SDKs provide. That leaves a single route for rendering on Linux, the mechanism that hands those raw frames to the application, which is called the Raw Data Pipe.